Victor Hunt is the CEO of Zingage, the Claude-powered AI agent platform for home-based care. He said that the people running home care agencies can redirect their energy away from putting out fires and toward growing the business and improving care quality. In Hunt's words, "Agencies can now run true 24/7 operations without burning out their teams."